The `--effort` flag in Claude Code takes a level name at launch and sets the effort level, meaning how hard the model works, for that session only:

```bash
claude --effort low
```

This differs from the `/effort` slash command, where a level from low through xhigh persists into the next session. The flag is therefore the right method when a level is wanted for one run.